Ninety days is what a three-month retention setting means for a Claude Enterprise organization, because every month is treated as 30 days regardless of its calendar length. Thirty days is also the shortest period that can be chosen. Both rules belong to the custom data retention controls, which set how long Claude stores an Enterprise organization's chat and project data.